Internal champions are the people who drive peer adoption of Claude Cowork in an enterprise rollout, in the phase that follows technical setup. The organization should identify 2–3 of them per department and make them part of the pilot group. They are chosen early, while the rollout team is being assembled during planning and before any admin console is touched.